Flashcards for a Portuguese course need one example sentence each, and the developer generating them in Go wants Claude to skip deliberation and just write. She adds the Anthropic Go SDK's off switch for thinking, Claude's internal reasoning:

```go
Thinking: anthropic.ThinkingConfigParamUnion{
    OfDisabled: &anthropic.ThinkingConfigDisabledParam{},
},
```

With `Model: "claude-sonnet-5-6"`, the call comes back as a 400. The value is spelled correctly and is the SDK's way to disable thinking, but this model does not accept it. Thinking is always on for Claude Opus 5.6, Claude Sonnet 5.6 and Claude Opus 5.5, and all three return a 400 for `OfDisabled` at every effort level, so retrying at a different effort will not clear the error.

The fix is to remove the `Thinking` field and lower `Effort` under `OutputConfig`, the setting that controls thinking depth on these three models.